# Design note: saved copies of Claude Tag Bundle lists go stale

A Claude Tag Bundle is a set of instructions, repositories, plugins, credentials and domain entries that can be attached to Slack channels and workspaces. The Claude Tag API (beta, header `experimental-claude-tag-2026-10-21`, Claude Enterprise organizations only) updates repositories and plugins by replacing lists, so a sync job that sends an old copy can cause damage in two ways.

**Repository names can change owners.** A former name is one that has since changed on GitHub. The API normally refuses it. If another repository or GitHub organization has taken the name and you may add it, Update Bundle Repositories accepts it when:

- the request also carries the renamed repository's current name;
- the list was changed after the rename, so the Bundle stores the new name;
- two renames happened with no stored-name update between them, and you send the middle name;
- the repository was deleted or transferred;
- the entry is `owner/*` and a different connected GitHub organization now has that name.

Acceptance grants access to the name's new holder and drops any renamed repository or organization missing from the request.

**Plugin lists change between requests.** A person can edit the list in claude.ai, even in read-only mode. Connecting a credential can also change it, because for some services claude.ai adds Anthropic's plugin for that service. Update Bundle Plugins removes whatever you omit, and adding it back is not always possible.

**Design decision.** Read before each write, then merge. Get Bundle Plugins returns the full list unpaginated, without indicating what loads. Keep entries that look odd: plugins hidden from members after being added, plugins that stopped loading, and claude.ai entries that aren't plugin IDs can all be sent back unchanged.